Claude Models on Google Cloud (Google managed) supports the web search tool through the Messages API, on all models. The support has one limit: only the basic version, `web_search_20250305`, is offered. Dynamic filtering, in which Claude runs code to keep only the relevant search results before they reach its context window, belongs to `web_search_20260209` and later versions and is therefore not available on this platform. Basic search still returns real-time web content with citations.